Preservation outside a CMEK (customer-managed encryption key) means that Anthropic may keep specific records under Anthropic-managed encryption in narrow cases. Two of those cases come with concrete examples. Retention required by law is illustrated by material reported to NCMEC under 18 U.S.C. § 2258A. Exigent risk of serious harm is illustrated by imminent threats of violence, offensive cyberattacks, and CBRNE weapons development. The third case is a violation of Section D.4 of the Commercial Terms of Service or equivalent terms in another applicable agreement.